**Web access that doesn't hinge on the backend**

When an agent in self-hosted Claude Managed Agents has to reach the web whichever inference provider is in use, its tool list can mislead you. The built-in `web_search` and `web_fetch` need web tools turned on, and they vanish from runs without any error on a provider or gateway format that doesn't support them, while staying listed. Three kinds of tools work with all providers: MCP tools, custom tools, and tools run by your workers. For web access on such a backend, use a custom tool or an MCP server.